**I've been watching swing videos for months. My impression is that the PGA – Play Golf listing admits videos have some value but still ranks lessons above them. Is that fair?**

Yes, that is its position. The listing for PGA – Play Golf, a coach-finding app in the Claude marketplace, puts it this way: "Online tips and videos can help, but taking a lesson with the right coach is the most effective way to make lasting improvements and play better golf with confidence." It doesn't dismiss videos and tips, and its claim for lessons is tied to having the right coach. Bear in mind that this is the listing's own claim, made in the description of an app for finding coaches and booking lessons.